A Multi Round-Trip Request (MRTR) retry, in the Model Context Protocol (MCP) Streamable HTTP transport at revision 2026-07-28, carries the same `Mcp-Method` and `Mcp-Name` headers as the original request. MRTR is the mechanism that embeds server-to-client interactions (sampling, elicitation, roots) in results as input requests. Since those two headers are unchanged on the retry, they do not reveal it. Only `inputResponses` or `requestState` in the request body identifies the request as a retry.